Not everyone on Hector's staff list originates loans. As office administrator for a lender, he also looks after the accounts of other team members, and this week one is changing branches while another is returning after an absence.

nCino Mortgage Admin MCP, a Claude marketplace plugin for nCino Mortgage administrators, has a group of tools for team members that is separate from its loan officer tools. The group includes:

```
ncino_mortgage_create_team_member
ncino_mortgage_get_team_member
ncino_mortgage_change_team_member_org
ncino_mortgage_disable_team_member
ncino_mortgage_enable_team_member
```

For the move, the tool whose name fits is `ncino_mortgage_change_team_member_org`. For the person coming back to a disabled account, it is `ncino_mortgage_enable_team_member`. The remaining three create a team member, get one and disable one. Hector makes these requests by talking with Claude.